**Q: Call me a skeptic, but aren't the big savings quoted for Claude Sonnet 5.5 and Claude Opus 5.5 just price cuts?**

Mostly not. On Anthropic's SWE-bench Pro subset at default effort, Claude Sonnet 5.5 cost 87% less per solved task than Claude Sonnet 5, and still 85% less when billed at Sonnet 5's prices. Claude Opus 5.5 cost 78% less per solved task than Claude Opus 5, and about 69% less at Opus 5's prices. Most of each saving survives the repricing.

Your skepticism fits better on scope. Those figures belong to one coding subset, and the saving depends on the work: 40% on typical workloads for the Opus upgrade, and up to 30% for most work for the Sonnet upgrade.